Hana builds a coding assistant that runs commands in a sandbox on Windows. Her app keeps its own configuration directory in the user's folder, and she wants that directory off limits in every run without repeating the rule each time.

Anthropic Sandbox Runtime (srt), in alpha on Windows, calls this a persistent exclusion: a path left out of the profile read grant for every session. The embedding program's own configuration directory is a typical example. The path must be inside the profile, and it can be written as absolute or relative to the profile.

There are three ways to supply it. Hana can pass it as `profileExclude` to the install, as `exclude` to `grantWindowsProfileRead()`, or on the command line, where the flag is repeatable:

```
srt-win profile grant --exclude <path>
```